Halfway through comparing Claude configurations for a grant-application reviewer, a developer records that one model-and-effort combination costs much more than expected. She writes "this model is expensive" in her notes and prepares to drop it.

The model may not be the cause. A change of model or effort can silently turn a healthy prompt cache into a cost regression that looks like model behavior. The cache is per-model, and on the Messages API the top-level effort shapes the rendered prompt, so both kinds of change touch caching. Before discarding the combination, she should check that breakpoints are set, that the cached prefix is free of dynamic content, and that `cache_read_input_tokens` is nonzero in that run's responses. The same check belongs after every step of the model × effort search, not only at setup.